**Decision guide: Claude Cowork or Claude in Microsoft 365?**

Claude can help with office work in two places. Claude Cowork builds finished deliverables from many sources. Claude in Microsoft 365, an add-in for Word, Excel, PowerPoint and Outlook, refines, debugs and shapes a file you are already working on and carries its context into other documents. The shape of the task decides between them.

| Your situation | Use |
|---|---|
| A brief has to be built from twenty source files | Claude Cowork |
| A report must be pulled together from your CRM and three Slack channels | Claude Cowork |
| A workflow needs to run on a schedule | Claude Cowork |
| You are editing an Office file in place | Claude in Microsoft 365 |
| You want context to move from one Office app to the next | Claude in Microsoft 365 |

**First question: does the work pull from many sources and end in a deliverable?** If so, reach for Cowork.

**Second question: are you working in the Office files themselves?** If so, reach for Claude inside Microsoft 365.

**What if both answers are yes?** That is the common case, because most real work uses both. Cowork can build the first draft of a deck, and you then open it in PowerPoint and refine it with Claude in the slide. Cowork can pull data into a model, and you then open it in Excel and ask Claude to investigate an outlier you spotted. The handoff is clean, since both surfaces work on the same file.